Farid's gateway removes body fields it doesn't know. Developers using Sonnet 5.5 in Claude Code now hit a `400`: `messages.N: system content must contain at least one block`.

The cause is effort set per turn. On models such as Opus 5.5, Sonnet 5.5, Haiku 5.5, Fable 5.2 and Fable 5.1, Claude Code pairs a beta header with `output_config.effort` on `role: "system"` entries. Such an entry is either a system message or one with empty content. When a gateway strips the field from an empty entry, this error results.

Farid can forward both the header and the field. Otherwise he can stop the field and the empty entries with a variable, for example in the `env` block of managed settings:

```json
{
  "env": {
    "CLAUDE_CODE_DISABLE_EXPERIMENTAL_BETAS": "1"
  }
}
```